`WebSearchTool20260318Param` and `CodeExecutionTool20260120Param` enable web search and code execution in the Anthropic Go SDK. Both are Anthropic-defined and server-executed, so the search or the code runs on the server rather than in your Go process. Each is wrapped in a `ToolUnionParam` with its matching field, `OfWebSearchTool20260318` or `OfCodeExecutionTool20260120`, and an empty struct literal suffices for both.

```go
tools := []anthropic.ToolUnionParam{
    {OfWebSearchTool20260318: &anthropic.WebSearchTool20260318Param{}},
    {OfCodeExecutionTool20260120: &anthropic.CodeExecutionTool20260120Param{}},
}
```